**Review runs options for a GitHub organization in Claude Code Review**

**Review runs** on a GitHub organization's row in Claude Code Review's **Repositories** table offers four options. Three are the same ones an individual repository has: **Once after PR creation**, **After every push**, and **Manual (@claude review)**. The fourth is **Off**. An Owner or Claude Ship admin reaches them by clicking **Edit** on the organization's row in **Organization settings > Claude Ship** on claude.ai. Selecting **Off** there also turns off repositories in that organization that were added one at a time.